# Filling in the placeholders of a CMEK key policy on Claude Platform on AWS

Anthropic's sample AWS KMS policy for a customer-managed encryption key (CMEK) is a template. Work through its placeholders in this order.

1. **Replace every `<AWS_ACCOUNT_ID>`.** Use the ID of the AWS account that hosts your organization. The first occurrence is the principal `arn:aws:iam::<AWS_ACCOUNT_ID>:root` in `AccountRootAdmin`, the unconditioned statement that allows `kms:*` on `"Resource": "*"`. The others are in the `aws:SourceArn` values.

2. **Look up the compartment ID.** In the Claude Console, go to the Data retention page at platform.claude.com/data-controls/retention, pick the workspace in the dropdown at the top, and copy **Compartment ID** from under **Encryption key**. The Get Workspace endpoint gives the same value in `compartment_id`.

3. **Put it in place of `<COMPARTMENT_UUID>`.** The placeholder is in the condition of `AllowClaudePlatformOnAWSCrypto`:

```json
"Condition": {
  "StringEquals": {
    "kms:EncryptionContext:anthropic:compartment_uuid": ["<COMPARTMENT_UUID>"]
  },
  "ArnLike": {
    "aws:SourceArn": "arn:aws:aws-external-anthropic:*:<AWS_ACCOUNT_ID>:workspace/*"
  }
}
```

   Only workspaces whose compartment IDs are in that array can use the key for encryption and decryption. Add one entry per workspace, and count every workspace that has the key attached already. If every workspace in the AWS account should be able to use the key, remove the `StringEquals` entry and leave `ArnLike` as it is.

4. **Fill `<WORKSPACE_ID>` only if you write full workspace ARNs.** The sample uses `workspace/*`, so this placeholder appears only in the explicit form:

```text
arn:aws:aws-external-anthropic:<REGION>:<AWS_ACCOUNT_ID>:workspace/<WORKSPACE_ID>
```

   It takes the workspace ID, which begins with `wrkspc_`. The compartment ID from step 2 is a different identifier and is wrong in this position.